**Handling `allow_any_value` and project IDs**

`allow_any_value` reflects a project tag key setting that an organization owner can switch at any time. Code calling the beta project tag endpoints of the Claude Admin API therefore shouldn't store it between runs. Project IDs have a rule of their own: an ID is an opaque string, and code sends it unchanged, as in this path:

```
GET /projects/{claude_project_id}/tags
```